**Q: Just checking before I start: the target in the Binder Gauntlet sample is only the stripped-down PD-L1 domain, with no sugars or membrane modelled, yes?**

That's right. The design construct in the PD-L1 sample of the binder-gauntlet skill (anthropics/life-sciences) is the bare IgV domain: residues 18–132 of UniProt Q9NZQ7, 115 residues, written to `target/construct.fasta`. It has no glycans, no membrane and no PD-L2 to be selective against. A membrane-proximal or glycan-shielded face is therefore among the cases that the sample does not cover, and its README describes those cases as harder. Human PD-L2, the closest paralogue of PD-L1, appears only as an optional counter-target control in the reference panel.